Transcribed letters from the 1800s fill a genealogy app, and users ask what an ancestor wrote about a voyage. The developer asks the model for quotes, then searches each letter for matching words to highlight, which fails whenever one word differs.

Letters are simple prose, the case for the plain text document type in the Claude API's citations feature. The developer sends a whole letter, and the API divides it into sentences automatically. Every citation, a pointer from a claim to its supporting passage, locates that passage by character position, with the first character at index 0.

```json
{
  "type": "document",
  "source": {
    "type": "text",
    "media_type": "text/plain",
    "data": "We sailed in March. The crossing took six weeks."
  },
  "citations": {"enabled": true}
}
```

The app then highlights from `start_char_index` up to, but not including, `end_char_index`. All active Claude models support citations.